**We have three different Agent SDK agents sending to one collector, and they all show up as "claude-code". Why can't I tell them apart?**

That label is the default. Each Claude Agent SDK agent runs the Claude Code CLI, which does the OpenTelemetry export, and the CLI reports `service.name` as `claude-code` unless you say otherwise. When you run several agents, or run the SDK next to other services that export to the same collector, override the service name and add resource attributes so your backend can filter by agent. Use `OTEL_SERVICE_NAME` for the name and `OTEL_RESOURCE_ATTRIBUTES` for the extra attributes. If the agents share a process, pass the variables through each agent's `env` option.